**List Federation Rules (Claude API, beta)**

List Federation Rules is an endpoint in the beta organization part of the Claude API. It is called with the HTTP method and path below, and it returns the federation rules that exist in your organization.

```
GET /v1/organizations/federation_rules
```

Archived rules stay out of the result unless you ask for them with `include_archived=true`. The call needs an OAuth access token carrying the `org:admin` scope, and an Admin API key will not work for it.